**Q: My read is that launch-your-agent starts with one agent and only moves to several when the job really calls for it. True?**

That's right. Multiagent defaults to no in Anthropic's launch-your-agent skill, and one job with one context gets a single agent. The skill turns to a coordinator plus roster (the `multiagent` setting in Claude Managed Agents) in three situations: genuinely separable specializations with different tools, credentials or models per role, fan-out over many independent items, or an escalation tier. The limits it gives are depth 1, at most 20 roster agents and at most 25 threads. Build order is fixed too. The single most valuable subagent comes first, and the coordinator is added only after at least one subagent works alone.